**Decision guide: when a Claude Managed Agents coordinator with specialists fits**

Claude Managed Agents supports a multi-agent coordinator pattern, configured through the beta `multiagent` coordinator config. One coordinator agent sends work to specialist subagents in sequence, collects what they report, and writes the final deliverable itself. The Claude Cookbook recipe "Multiagent: coordinate a specialist team", published May 3, 2026, demonstrates it. Three questions help decide whether a task suits the pattern.

*Do the steps draw on different sources and different kinds of judgment?* This is the main signal. The recipe automates sales proposals for Northstar, a fictional vendor of workflow-automation software. A proposal needs web research on what a prospect's segment prioritizes, a choice of two case studies from a library, and pricing modeled from an internal rules sheet. Each of those becomes one specialist: a researcher, a librarian and a pricing modeler.

*Would it help to keep some material away from some roles?* Giving each role only its own tools has two stated payoffs in the proposal example. The pricing specialist is kept from pulling a competitor's number off the web, and the coordinator's context stays free of the full case-study library, because the librarian does the reading and returns only its two picks.

*Is a second opinion useful before the final write?* The `multiagent` config in the recipe lists an advisor entry alongside the three specialists. The advisor is a model rather than an agent, and the coordinator consults it before writing the proposal, to check the case-study picks and the pricing framing.

A task that matches on the first question is a candidate for this pattern. The other two questions shape how the team is configured.